While debugging a Claude Haiku 5.5 integration, a developer may want to read how the model approached a request and find no thinking text in the response. That absence is the default on this model, and it differs from the behavior of Claude Haiku 4.5. What can be obtained is a summarized form of the thinking, and the Claude API returns it when the request sets `thinking.display` to the value `"summarized"`.